Whether new background sessions in Claude Code's agent view will run in fast mode is shown by the hint beneath the dispatch input, the field where you type prompts, not by the header. Two conditions must be met: fast mode has to be available to you, and the model chosen with `/model` has to support it. Choose the model first, then enter `/fast on`; `/fast off` disables it again. Agent view, opened with `claude agents`, is a research preview, and the `/fast` command requires v2.1.299 or later.